**Q: Is there a call in the Claude for Foundation Models package to check how many tokens my prompt is before sending?**

No. Token counting is one of the Claude API features that this beta Swift package does not expose. It conforms Claude to the `LanguageModel` protocol of Apple's Foundation Models framework and surfaces only the capabilities that protocol can express, and token counting is not among them. When handling oversized prompts after the fact, be aware that the usual too-long-prompt error arrives as an error type the package doesn't make public. Catch it with a general `catch` and read `localizedDescription` for the API's message.